Ben sells for a small cybersecurity startup and has one free afternoon for follow-ups. He knows several of his prospects are stuck at stage 3, but a bare list of names wouldn't tell him whom to call first.

When asking Claude Tag for stalled deals in Slack, the part of the prompt that makes the answer usable is the question about time:

```text
@Claude which deals are stuck in stage 3, and how long has each been there?
```

The first half identifies the stuck deals. The second half, "how long has each been there", is the actionable one, because aging (the time a deal has spent in its stage) shows which deal to work first. Ben posts the full prompt in the deal channel, which has the required Go-to-market connection to the CRM, and plans his afternoon from the durations in Claude's reply.